For a fitness coaching app, a developer wants to group each member's Claude requests in his traces. The member's email address is handy as a label, and he assumes it stays out of the exported data because prompt recording is off.

That assumption is wrong for the Anthropic SDK's OpenTelemetry option `conversation_id`, which links calls into one conversation. Content mode decides whether spans, the SDK's trace records, include prompts and responses: `metadata_only` is the default and `content` includes them. The conversation ID is exported in both modes, under `gen_ai.conversation.id`, so personal data and secrets must stay out of it.

A neutral label such as `conv_42` works. In the Python SDK, with an existing `client`:

```python
session_client = client.with_options(
    open_telemetry={**client.open_telemetry, "conversation_id": "conv_42"}
)
```